# Frequently Asked Questions: Objects and Builders in the Anthropic Java SDK

**Where are the setter methods on request and response objects?**

There are none. The Anthropic Java SDK, which gives Java applications access to the Claude API, makes these objects immutable, meaning that their values are fixed once they exist. Most of the classes offer a builder, a helper that collects values and produces the finished object when `build()` is called.

**How do I change one field of a request that is already built?**

Call `toBuilder()`, which turns the instance back into a builder, set the field and build again. If `params` is an existing `MessageCreateParams`, this produces a copy with a different token limit:

```java
MessageCreateParams modified = params.toBuilder()
    .maxTokens(2048L)
    .build();
```

The result is a second object. Edits to a builder never reach something that was built earlier, so `params` holds the same values as before.

**Does every class have a builder?**

No. Two kinds of class lack both a builder and `toBuilder()`. A union, a class that holds one of several alternative types, comes from one of its static methods, for example `ContentBlockParam.ofText()`. An enum-like class such as `Model` supplies constants like `Model.CLAUDE_OPUS_5_6`, and its `of()` method covers a value with no constant.

**What do I do with the object after building it?**

Hand the `Params` instance to the client method that matches it. The SDK deserializes the response into an instance of a Java class. For the Messages call, `client.messages().create(...)` accepts a `MessageCreateParams` and gives back a `Message`.

**Why did `build()` throw an `IllegalStateException`?**

That exception is the normal reaction of `build()` when a required body parameter or property has not been set. Look through the builder chain for the required value that is absent and supply it.